Ingrid runs an automated review job that calls `claude -p` on her team's repository. The repository defines a database connection that is handy for developers but has no place in the job. Her workaround is a script that deletes the configuration file before each run.

The connection is a project-scoped MCP server from `.mcp.json`. It loads because Claude Code can't show its approval prompt in `claude -p` runs, Agent SDK sessions, or cloud sessions outside a project's threads. Ingrid can keep it out without touching the file:

- **Block that one server.** Add it to `disabledMcpjsonServers`, which blocks it in every permission mode.
- **Exclude project settings entirely.** Use the `--setting-sources` flag, or the `settingSources` option in the Agent SDK.

The first option targets a single server. The second is broader, because it leaves out project settings as a whole, so it suits a job that needs none of them.